Thinking rounds between tool calls, which Claude Platform calls interleaved thinking, raise what a tool-using turn costs. When a model such as Claude Sonnet 5.6 reasons about a tool result, that round is billed as output tokens. The same round is then billed as input for the rest of the turn. A turn with several rounds pays this way for each of them, so an estimate that counts only the tool calls and the final answer leaves the reasoning out.